# Questions and Answers on Claude Cookbooks Recipes

The answers below concern the Claude Cookbooks, the code and guides in the GitHub repository anthropics/claude-cookbooks.

**Which topics fall under Capabilities?**
Three do: classifying text and data with Claude, summarizing text, and retrieval augmented generation, the technique of enhancing Claude's responses with external knowledge.

**Is there material on working with images?**
Yes, in the Multimodal Capabilities category. Its vision notebooks cover getting started with images, best practices for vision, interpreting charts and graphs, and extracting content from forms.

**Does any recipe produce images?**
The recipe in `misc/illustrated_responses.ipynb`, also under Multimodal Capabilities, pairs Claude with Stable Diffusion for image generation.

**How does the PDF recipe handle documents?**
It parses PDFs and passes them to Claude as text. It is listed under Advanced Techniques, not among the vision notebooks.

**Can two Claude models be combined in one recipe?**
The Sub-agents recipe does this. Found at `multimodal/using_sub_agents.ipynb` and listed under Advanced Techniques, it shows how Haiku can be used as a sub-agent in combination with Opus.

**What helps when an application needs consistent JSON from Claude?**
Advanced Techniques includes a recipe on enabling JSON mode, whose purpose is to ensure consistent JSON output.

**Are evaluation, moderation and caching covered?**
Each has its own Advanced Techniques recipe. One uses Claude to automate the prompt evaluation process, another uses Claude to create a content moderation filter for an application, and a third teaches techniques for efficient prompt caching.